**Comparison: tool-result limits across MCP environments**

An MCP app pairs an MCP server with a widget rendered inline in chat, and the same app can behave differently depending on where it runs. The payload-budgeting reference in the `build-mcp-app` skill of Anthropic's mcp-server-dev plugin describes these limits on tool-result text:

| Environment | Limit on tool-result text |
|---|---|
| claude.ai | Roughly 150,000 characters |
| Claude Desktop | Roughly 150,000 characters |
| Claude Code | About 25k tokens |
| MCP Inspector | No cap |

The last row affects testing. A large result passes through MCP Inspector, so an app that succeeds there and breaks in Claude Desktop most likely has a payload that is too big.

In a capped host, an over-limit result is replaced by a file-pointer string. The widget's `ontoolresult` handler gets non-JSON, `JSON.parse` throws, and the user reads something like "Bad payload: SyntaxError: Unexpected token 'E'", a message that never mentions size.

The reference's TypeScript example has the server impose its own limit:

```ts
const MAX = 130_000;
let out = rows;
if (JSON.stringify(out).length > MAX) {
  const keep = referencedFields(spec); // field: + datum.X refs
  out = rows.map((r) => pick(r, keep));
  if (JSON.stringify(out).length > MAX) {
    const per = JSON.stringify(out[0] ?? {}).length || 1;
    out = out.slice(0, Math.floor(MAX / per));
  }
}
```

Rows longer than 130,000 serialized characters are first reduced to the columns that the rendering spec references. When that is not enough, the first row's JSON length stands in for per-row size, and the array is sliced to the number of rows that this estimate allows.